**Have Claude's thinking titles left beta on any platform yet? And where do they stand on zero data retention?**

Thinking titles, the short status lines streamed on the Messages API while Claude thinks, have beta status on every platform that offers them:

- Claude API
- Amazon Bedrock
- Claude Platform on AWS
- Claude Models on Google Cloud, both Anthropic managed and Google managed
- Microsoft Foundry

Each request needs the `thinking-display-titles-2026-12-01` beta. On Bedrock's `bedrock-runtime` endpoint, Claude 4.6 and earlier models might reject that header with a 400 error.

As for zero data retention (ZDR), the feature is eligible, though restrictions apply to Covered Models.